**Opting in before clearing anything**

Both tool result clearing and thinking block clearing on the Claude API belong to one feature that is still in beta, so requests have to opt in. That feature is context editing, which selectively removes content from conversation history. Opting in means sending a beta header with the API request, and the same header covers both kinds of clearing. Its exact value is `context-management-2025-06-27`. With the Python SDK, it is passed as `betas=["context-management-2025-06-27"]` on `client.beta.messages.create`.